Joel manages a local band and needs two videos: one where fans can follow the lyrics, and a short, loud teaser that should stop people from scrolling past.

The QuickDesign CLI command `quickdesign video subtitle` offers a caption preset for each. For the lyric video there is `karaoke`: bold white Montserrat at size 80 with a yellow highlight, centered, 3 words per line, meant for music or lyric content. For the teaser there is `reels-pop`: yellow Bebas Neue at size 110 in black weight (the heaviest option) with a red highlight, a 4 px black stroke, center position and 1 word per line, meant for punchy, attention-grabbing hooks.

```bash
quickdesign video subtitle ./final.mp4 --style karaoke -o ./final-subbed.mp4 --wait
```

Swapping in `--style reels-pop` gives the teaser its look.